For accounts payable accruals, which book goods or services received but not yet invoiced at period end, the `journal-entry-prep` skill in Anthropic's finance plugin gives four key considerations. The accrual should be reversed in the following period, and auto-reversal is recommended. The estimation methodology should stay consistent period over period. The basis for each estimate, such as the purchase order (PO) amount, contract terms or historical run-rate, should be documented. Actual amounts should be tracked against the accrual to refine future estimates.